Suppose two telemetry destinations both cover a workspace, so the Claude API sends that workspace's spans to each of them. If one of the two is removed, the API stops sending spans to it, while the remaining destination continues to receive the workspace's spans. This is how the beta Delete a Telemetry Destination endpoint behaves, called as `DELETE /v1/organizations/telemetry_destinations/{destination_id}`.